**Q: I'm fairly new to this. When people say they review algorithms by hand to speed up an app, what are they doing, and why isn't that enough?**

Anthropic's article "Optimize code performance quickly" (October 6, 2025) describes manual algorithm review as going through code systematically to look for nested loops, inefficient data structures and redundant operations. The reviewer calculates time complexity, meaning how running time grows as input grows, and replaces brute-force solutions with optimized implementations.

The article identifies a limit to this method. It requires deep knowledge of the codebase, and modern codebases can contain upwards of hundreds of thousands of lines. Critical bottlenecks, it says, hide in unexpected places that escape the initial review.